**Q: Should a Claude coding agent consult the advisor as its very first action, and then before every step?**

Neither. Anthropic's suggested timing prompt for the beta advisor tool (`advisor_20260301`) tells the executor, the faster model doing the work, to orient itself first by locating files or fetching sources. It then calls the stronger advisor model before substantive work like writing, editing or declaring an answer.

The prompt adds three more triggers: being stuck, weighing a change of approach, and believing the task is finished. For anything longer than a few steps, it asks for at least one call before committing to an approach and one before declaring done. On short reactive tasks, where fresh tool output dictates the next move, repeat calls aren't needed, because most of the value comes from the first one.